`cma-onprem` and `cma-onprem-admin` are the earlier names of two parts of self-hosted Claude Managed Agents, and they matter during a rollback. On release 0.15.0 or earlier, the Docker Compose service later called `cma-server` is named `cma-onprem`. On release 0.14.0 or earlier, the command later called `cma-server-admin` is named `cma-onprem-admin`. The cutoffs differ: 0.15.0 for the service and 0.14.0 for the admin command. An operator who rolls back types the names that belong to the release being restored.